A property-management firm's lease analyzer on an Azure VM called the Claude API without trouble until someone attached another identity to the machine for a storage project. Now its sign-in fails.

The analyzer uses Workload Identity Federation (WIF), and the VM now has more than one user-assigned managed identity. The token request has to pick one by adding:

```
client_id=<IDENTITY_CLIENT_ID>
```

When `client_id` is missing, the symptom depends on the resource:

- **System-assigned identity enabled:** the request silently falls back to that identity. The token then fails the Anthropic federation rule's match on `oid`, the claim holding the identity's object ID.
- **No system-assigned identity:** the token request fails outright as soon as a second user-assigned identity is attached.

The firm should pass the client ID of the identity that its federation rule matches. Azure recommends always specifying `client_id`.